**Q: Env vars are just strings. If I pass `1280x720` as the viewport to the computer-use-best-practices quickstart in Anthropic's claude-quickstarts, I expect it gets converted to a pair of numbers for me. Does it?**

It does. The quickstart coerces string configuration values to the type declared for that field on its `Config` dataclass in `constants.py`. The documented conversions are:

- `"true"` becomes `True`
- `"80"` becomes `80`
- `"1280x720"` becomes `(1280, 720)`
- `"none"` becomes `None`, for optional ints

Pinning the browser viewport therefore takes one variable, whose string is turned into a tuple:

```bash
CU_BROWSER_VIEWPORT=1280x720 python -m computer_use "..."
```

Note the condition on the last conversion: `"none"` maps to `None` where the field is an optional integer.